Agent Skills, which bundle instructions, metadata and optional resources for Claude, are supported on six 4-series models. Four are Opus models: `claude-opus-4-8`, `claude-opus-4-7`, `claude-opus-4-6` and `claude-opus-4-5-20251101`. The remaining two are `claude-sonnet-4-6` from the Sonnet family and `claude-haiku-4-5-20251001` from the Haiku family. Two of the six identifiers end in a date suffix, which is part of the ID as listed.